Where a rate limit strikes decides who deals with it. Inside a session that a Claude Managed Agents (beta) scheduled deployment has started, limits on the underlying API calls are the session's own responsibility. At the earlier step of creating the session, there is no second attempt for that occurrence: the schedule waits for its next cron time. That failed attempt is logged at once as a deployment run of type `session_rate_limited_error`.